**Design note: deployment options for an editing service built on the text editor tool**

This note records where a service that uses Claude's text editor tool can run and which models it can call. The tool gives Claude commands for viewing, creating and changing text files.

**Execution location.** The tool is client-side, so file operations happen in our own environment. Claude sends each command as a `tool_use` block, our service performs the read or edit, and the result is returned to Claude.

**Platform choice.** Stability status does not narrow the options. The tool is stable on the Claude API, on Microsoft Foundry, on Claude Platform on AWS, on Amazon Bedrock along with bedrock-runtime, and on Claude Models on Google Cloud, whether Google managed or Anthropic managed.

**Data retention.** The text editor tool is ZDR eligible, where ZDR stands for zero data retention. Covered Models come with restrictions on that eligibility.

**Model allowlist.** The service should accept only models that support the tool, of which there are twenty:

```
claude-fable-5-2
claude-mythos-5-2
claude-fable-5-1
claude-mythos-5-1
claude-fable-5
claude-mythos-5
claude-mythos-preview
claude-opus-5-6
claude-opus-5-5
claude-opus-5
claude-sonnet-5-6
claude-sonnet-5-5
claude-sonnet-5
claude-haiku-5-5
claude-haiku-4-5-20251001
claude-opus-4-8
claude-opus-4-7
claude-opus-4-6
claude-sonnet-4-6
claude-opus-4-5-20251101
```

Two of these identifiers carry a date suffix, `claude-haiku-4-5-20251001` and `claude-opus-4-5-20251101`, and the configuration should store them exactly as written.